**Q: In a Zoom OAuth callback, you exchange the code for tokens first and then check `state`, correct?**

No, the order is the reverse. In the callback example from the Zoom plugin for Claude, a partner-built plugin in anthropics/knowledge-work-plugins, the `/callback` route reads `code` and `state` from `req.query` and compares `state` with `req.session.oauthState` first. A mismatch returns HTTP 403 and flags a possible Cross-Site Request Forgery (CSRF) attack. The authorization code is exchanged for tokens only when the two values match.

```javascript
app.get('/callback', async (req, res) => {
  const { code, state } = req.query;
  const sessionState = req.session.oauthState;

  if (state !== sessionState) {
    return res.status(403).send('Invalid state parameter - possible CSRF attack');
  }

  delete req.session.oauthState;

  const tokens = await exchangeCodeForToken(code);
  // ...
});
```